**Decision record: internal chargeback for a Claude Enterprise organization**

**Context.** The company runs a Claude Enterprise (claude.ai) organization and wants a monthly view of who used what.

**Decision.** Build on the Usage and Cost Analytics API (beta): `GET /v1/organizations/analytics/usage` and `GET /v1/organizations/analytics/cost`.

**Credential.** The job holds a `read:analytics` key, which is what Claude Enterprise organizations use for these endpoints. An Admin API key or an `org:admin` OAuth token is the credential for Console organizations.

**Breakdown.** Requests group by `actor`, `product` and `model`, three of the five `group_by[]` dimensions that one request allows. Dimensions left out return `null`, so the loader accepts nulls in those columns. The prototype calls curl with `--globoff` on account of the brackets in the parameter name.

**Filters ruled out.** The first draft filtered on `workspace_id`. On Claude Enterprise, a filter on `workspace_id`, `api_key_id` or `service_tier` matches nothing and raises no error, so the report would have come back empty without explanation. A misspelled `models[]` value or an unknown ID behaves the same way on either endpoint, so filter values get reviewed before release.

**Alternative rejected.** Four older Enterprise reports live under `/v1/organizations/analytics/`: `usage_report`, `cost_report`, `user_usage_report` and `user_cost_report`. All are legacy. They start at the same earliest date (2026-01-01), look back the same 456 days and lag by the same 4 to 24 hours as the new endpoints.

**Consequence.** Neither the new endpoints nor those four reports can supply pre-2026 history, and the legacy four offer no faster same-day view.